The owner of a twelve-person market research shop watches her best analyst lose most of a week to a forecast, while another employee spends mornings on the same repetitive chores. She wonders whether AI changes anything real for a company too small to hire its way out.

Elli Rader, Chief Revenue Officer of Blank Metal, a 30-person AI-native engineering firm, addressed this in a customer Q&A with Anthropic. "For a small company, Claude is a structural advantage," she said. She gave two reasons from her firm's experience. First, work that used to take days, whether data analysis, forecasting or research, now gets done in minutes. Second, repetitive tasks that once required someone's full attention can run in the background, which frees people up for higher-leverage work.

These are Rader's claims about Blank Metal, where Claude Cowork is the primary tool and Claude Code handles most engineering work.